# One accepted risk, read five ways

Suppose a store of Claude Compliance API Activity Feed activities holds an `attested` activity with `status` `accepted_risk`. The daily check joins it to the Security posture response: activity `organization_uuid` to response `organization_id` (the activity's own `organization_id` has the `org_` prefix), `control` to `controls[].id` (counting `mdm_cowork_required_organization` as `mdm_chat_required_organization`), and `created_at` to `attestation.attested_at`, compared as times rather than strings. The verdict depends on what the entry shows.

1. **Times equal, `state` `in_force` or `null`, `status` `failed_check_accepted_risk`.** Match. `attested_accepted_risk` pairs too. For comparison, `completed` pairs with `attested_completed`, and `control_failed` pairs with nothing.
2. **Times equal, `in_force`, `status` `attested_completed`.** The values do not pair, so this is a Look into, and Anthropic support is contacted once.
3. **Times equal, `state` `review_due`, `check_passing`, or `setting_changed`.** Expected, and the attestation is not in effect. Act once per new state without waiting for an activity; returning to `in_force` resets this.
4. **`attestation` `null`, `status` `passed`, `matches_profile`, or `exceeds_baseline`.** Expected. Store a placeholder, a stand-in record kept apart from stored activities.
5. **`attestation` `null`, and no earlier decision-table row fits.** Look into: it was most likely cleared, so store a placeholder and flag it for review once.

These readings apply equally to `changed` and `renewed` activities.

If a `lapsed` activity with `accepted_risk` later becomes the newest, a `null` `attestation` is a Match, as is an attestation carrying the earlier activity's time with `state` `check_passing` or `setting_changed`. A newest `cleared` activity, or no activity at all, matches a `null` `attestation` unless `status` is `failed` with a `null` `current_value`.